**No alerts in my inbox from Anthropic, so our Enterprise Frontier Safeguards bucket must be fine, yes?**

An empty inbox doesn't show that. For a customer-owned bucket under Enterprise Frontier Safeguards (in beta), you shouldn't rely on an email or on the bucket's status to warn you of a failure. The signal to watch is new objects under `slab/`, where Sealed Safety Data arrives. On Cloud Storage you can list it like this:

```bash
gcloud storage ls gs://<bucket_name>/<organization_id>/safeguards-data/slab/
```

If you notice a failure, tell your Anthropic account team as soon as you can. Restore the bucket as soon as you can too, because you can lose data when it stays broken.